A real estate listing writer reaches Claude through one cloud provider in production and another in a pilot. Its developer wants to measure tokens and time at different settings on both, and he is unsure whether the approach is stable outside Anthropic's own API.

The approach is an effort comparison, which sends one prompt at every level of effort, the setting for how many tokens Claude spends on a response. Anthropic's example of it is marked stable on these platforms:

- Claude API
- Amazon Bedrock
- Amazon Bedrock (bedrock-runtime)
- Claude Platform on AWS
- Claude Models on Google Cloud (Anthropic managed)
- Claude Models on Google Cloud (Google managed)
- Microsoft Foundry

The example is also marked ZDR eligible, with restrictions applying to Covered Models. If both of his providers appear above, he can run the comparison on each with real listing requests.